**TypeScript, Claude Managed Agents on Amazon Bedrock. Where are memory stores on the client, and what else is there?**

In TypeScript, memory stores are at `client.beta.memoryStores`. The Python spelling is `client.beta.memory_stores`.

Memory stores are one of three resources that the SDK supports for the Claude Managed Agents beta on Amazon Bedrock. These are the Python and TypeScript names for all three:

| Resource | Python | TypeScript |
| --- | --- | --- |
| Agents | `client.beta.agents` | `client.beta.agents` |
| Sessions | `client.beta.sessions` | `client.beta.sessions` |
| Memory stores | `client.beta.memory_stores` | `client.beta.memoryStores` |

The general Claude Managed Agents guides describe the Claude API and may show different names. On Amazon Bedrock, use the names above even when a guide disagrees.